Some AWS hostnames put the region ahead of the service name and exist in no other form. Claude Tag's federated agent access can't reach such a host through an AWS role connection, so the usual fix of switching to `service.region.amazonaws.com` isn't available for it. The step left to an admin is to contact Anthropic with the hostname. One host of this kind is an OpenSearch domain endpoint.